The server's `stdin` is the client's sending channel in the Model Context Protocol (MCP) stdio transport, in which the client launches the server as a subprocess. Under specification version 2026-07-28, the client writes two kinds of JSON-RPC messages to it, requests and notifications, and puts each one on its own line. The client MUST NOT write JSON-RPC responses.